Over several years, a historian has collected archive notes in an outliner whose pages link to one another. Copying passages into a chat window by hand has become tedious, and she wonders whether Claude could work inside the notes themselves.

Her notes live in Roam Research, an outliner-based, networked note-taking tool, and the Claude marketplace on claude.com lists a connector for it. The Roam Research connector lets Claude read, search and write directly in a user's Roam graphs, which hold the user's pages, blocks and daily notes. Claude works only with the graphs that the user selects. The historian adds the connector, signs in to Roam and picks the graph with her archive notes. Claude can then search that graph, read what it finds there and write in it.